**Downloading `claude-desktop-offline.deb` and its signature**

`claude-desktop-offline.deb` is the offline Linux package of Claude Desktop on third-party (3P), and `claude-desktop-offline.deb.asc` is its signature. Download both on an internet-connected computer that has `curl`, `dpkg-deb` and `gpg` 2.4.1 or later, such as an Ubuntu 24.04 computer. Start in an empty folder:

```bash
arch=x64
url=$(curl -fsS -o /dev/null -w '%{redirect_url}' "https://api.anthropic.com/api/desktop/linux/$arch/offline/latest/redirect")
curl -fo claude-desktop-offline.deb "$url"
curl -fo claude-desktop-offline.deb.asc "$url.asc"
```

For Arm devices, change `x64` to `arm64` in the first command. With both kinds of device, use a separate folder for each.